**`computer_toolset_20260801` for computer use on Claude Fable 5.2**

`computer_toolset_20260801` is the computer use toolset to declare when moving to Claude Fable 5.2. It takes the place of the earlier `computer_20251124` tool, which Claude Opus 5 accepts with its beta header. Claude Fable 5.2 responds to the earlier tool with a 400 error on every platform except Amazon Bedrock. Declaring the toolset is half of the change, because the application's agent loop also has to be updated for it.